**Does a customer's EFS bucket get a readable copy of every request?**

My customer holds their own bucket under Enterprise Frontier Safeguards (EFS) on Claude Platform, and they expect it to work as a full readable log of all their prompts and responses. Will it?

**Answer:** No. The readable copies of prompts and responses in EFS are called Transcripts, and a customer's own bucket gets them only for requests that lead to a Safety Case. A request that doesn't result in a Safety Case puts no Transcript in their bucket. Tell the customer to expect Transcripts for that subset of requests, which accompany the Safety Cases their team reviews, and not a readable record of all their traffic.